Adding a second tool server seemed simple for the developer at an independent bookshop chain: she put the events server's name into one config file on the Docker host. Claude's calls to it fail, and a log shows `no route for host`.

The log belongs to the proxy of an MCP tunnel in Claude Enterprise. On Docker Compose, two files in the install's deployment directory have to agree. `config/tunnel-client.yaml` lists names under `servers`, and `config/mcp-proxy.yaml` holds the proxy's routes.

The fix is to go through every name under `servers` in `config/tunnel-client.yaml` and add a route for it to `config/mcp-proxy.yaml`. After the edit, she applies the change. The subdomain in the connector's URL also has to match that route.